If a community skill's author puts a directive, role-change language, encoded content, unusual unicode, a multi-line string or ordinary prose where a freshness value should be, the field counts as absent. The offending text is still preserved for the record: it is written to the install log in truncated, quoted form and is never interpreted. This is how the installer in legal-builder-hub, a plugin in Anthropic's claude-for-legal repository, handles frontmatter fields such as `last_verified` and `verified_against`.